A student named Aiko is making her first open-source contribution, to the official Anthropic SDK for C#. She was taught to explain everything, so one line carries a note that repeats what the line does, and a private method has a five-line note above it.

Both would be flagged. REVIEW.md, the code-review instructions in anthropics/anthropic-sdk-csharp, lists among the issues to report as Important "a comment that restates the code, or that runs past three lines on a symbol that is not public".

The rule has two parts. A comment that only restates the code is reported wherever it sits. The three-line limit applies only to symbols that are not public, such as her private method. Aiko deletes the repeating note and cuts the five-line one to three lines or fewer.